Dmitri writes to Claude Code in Russian. His Control shortcuts sometimes stop responding, and he has been flipping back to an English layout before pressing them.

How Claude Code keybindings match a keypress under a non-Latin layout such as Cyrillic depends on the terminal. When the terminal uses the Kitty keyboard protocol and reports the key's US-layout position, Claude Code matches Ctrl shortcuts by that position. With a Russian layout active, Ctrl plus the physical W key then triggers `ctrl+w`.

In a terminal that doesn't report the position, Claude Code goes by what arrives. An ASCII control code triggers the Latin shortcut, while a keypress delivered as the Cyrillic character matches no binding at all, which fits Dmitri's symptom.

He keeps Latin key names such as `ctrl+w` in `~/.claude/keybindings.json` and moves to a terminal that uses the Kitty protocol and reports key positions.